**Checking an external key config against a KMS**

A customer who wants an external key config validated against their own key management service (KMS) can have Anthropic's beta Organization API do it. The request is `POST /v1/organizations/external_keys/{external_key_id}/validate`, where `{external_key_id}` is the ID of the config in question. Anthropic calls this endpoint Validate External Key.